**The Level 2 summary printout in the Claude Cookbook RAG guide**

The Level 2 (Summary Indexing) evaluation in the Claude Cookbook guide to retrieval augmented generation, published July 2, 2024, prints five metrics once both evaluations finish: Average Precision, Average Recall, Average MRR (Mean Reciprocal Rank), Average F1 and End-to-End Accuracy. The first four come from `evaluate_retrieval`, and the last comes from `evaluate_end_to_end`. Python's `:.4f` format shows each to four decimal places.

```python
print(f"Average Precision: {avg_precision:.4f}")
print(f"Average Recall: {avg_recall:.4f}")
print(f"Average MRR: {avg_mrr:.4f}")
print(f"Average F1: {f1:.4f}")
print(f"End-to-End Accuracy: {e2e_accuracy:.4f}")
```